The CTO of a vineyard-management app asks which pieces of its harvest-report agent could be brought onto company hardware. The developer's draft answer, "the agent," is too vague to plan around.

Claude Managed Agents has exactly two parts that a customer can host. One is the sandboxes: containers, VMs, or other isolated workspaces in which an agent's tools run commands and work on files. When the agent runs a script over yield spreadsheets, that happens in a sandbox.

The other is the service, which has three pieces: the API, the agent loop, and the storage for agents, sessions, and session history. The record of last week's reporting session is kept there.

The developer can now give two precise answers. Hosting only the first part is called self-hosted sandboxes. Hosting both is self-hosted Managed Agents. In either case the model runs elsewhere: at Anthropic or, with self-hosted Managed Agents, at a provider that you choose.